**Q: I'd like a Claude Code skill that writes notes to a separate log file for each session, so different sessions don't get mixed together. Is there an ID I can use in the filename?**

Use `${CLAUDE_SESSION_ID}`. Inside a skill's content, Claude Code replaces it with the ID of the current session. It suits logging, creating files that belong to one session, and matching a skill's output back to the session that produced it.

This `SKILL.md` does what you describe:

```yaml
---
name: session-logger
description: Log activity for this session
---

Log the following to logs/${CLAUDE_SESSION_ID}.log:

$ARGUMENTS
```

The variable supplies the filename, and `$ARGUMENTS` expands to everything you type after `/session-logger`, which becomes the text to log.